# Briefing: what a Contributor commits to in the Anthropic SDK for Rust's Individual CLA v2.2

**Subject.** The Individual Contributor License Agreement (CLA) v2.2 governs Contributions to the Anthropic SDK for Rust, a project of Anthropic, PBC.

**What is covered.** A "Contribution" is an original work of authorship that is intentionally submitted to Anthropic, PBC for inclusion in, or documentation of, any product it owns or manages, which the agreement calls the "Work." Modifications and additions to an existing work are included. The terms apply to present and future Contributions alike.

**The copyright grant.** Under section 2, Anthropic, PBC and recipients of software it distributes receive a copyright license that is perpetual, worldwide, non-exclusive, no-charge, royalty-free and irrevocable. It lets them reproduce the Contributions, prepare derivative works of them, and publicly display, publicly perform, sublicense and distribute both the Contributions and those derivative works.

**Representation of entitlement.** Section 4 has the Contributor state that they are legally entitled to make the grant. Where an employer has rights to intellectual property the Contributor creates that includes the Contributions, the Contributor represents that the employer gave permission to contribute on its behalf, waived those rights, or executed a separate Corporate CLA with Anthropic, PBC.

**Representation of originality.** Section 5 has the Contributor state that every Contribution is their original creation, and it points to section 7 for submissions on behalf of others. The Contributor further represents that submissions give complete details of any associated third-party license or other restriction they personally know of, related patents and trademarks among them.

**The commitment in return.** Anthropic, PBC shall not use Contributions in a way contrary to the public benefit or inconsistent with its bylaws in effect when the Contribution was made.